You click a Claude Code deep link, a URL beginning with `claude-cli://`, and no terminal appears. Most likely the machine has no handler registered for that scheme yet. Having launched `claude` earlier is not enough if nothing was sent, because an interactive session performs the registration at the moment you send something. The remedy takes four steps on the affected computer: run `claude` interactively, submit a prompt of any kind, quit, then retry the link. Sending that prompt is what registers the `claude-cli://` URL handler.